An engineering manager assembling a reading list for her team remembers an article that compared prompts to a map and the codebase to the territory. She needs the title, the date and the author for the citation. The piece is "A field guide to Claude Fable 5: Finding your unknowns," dated July 6, 2026, and filed under the product Claude Code. Its author is Thariq Shihipar, a member of technical staff at Anthropic. He writes in the first person about his own practice, so the advice is best attributed to him by name. His central term is "unknowns," the difference between the map (his prompts, skills and context) and the territory (the codebase, the real world and its actual constraints). The guide groups his patterns for finding unknowns into before, during and after implementation.